**Reply to a request for Claude Code output figures**

You asked for commits, lines changed and skill use per engineer from the Claude Enterprise Analytics API. Because our organization uses customer-managed encryption keys (CMEK), I can't give you reliable versions of those numbers from this API.

To protect our data, Anthropic leaves some details of Claude Code and Cowork use out of its usage analytics for CMEK organizations. The affected code-change and skill numbers can be zero or below actual use, and they should not serve as a measure of how much we use either product.

In user activity, under `claude_code_metrics.core_metrics`, `commit_count` and `lines_of_code` (lines added and removed) can both be zero, and `pull_request_count` can understate the real number of pull requests.

Skills are only partly visible. When someone starts a skill in Claude Code or Cowork by typing a slash command such as `/skill-name`, the use is absent from skill usage and from Cowork skill counts in user activity. A skill that Claude invokes with no slash command is still counted.

Connector figures are not a safe substitute, since they can be low too. With CMEK, or under some other data-handling restrictions, `distinct_connectors_used_count`, `distinct_user_count` and `unclassified_call_count` can be low on any date. Our Anthropic account team can tell us whether such a restriction applies. Separately, `distinct_session_connector_used_count` in connector usage (within `cowork_metrics` and `chat_cowork_unified_metrics.sessions`) can miss many Cowork cloud sessions, the ones that run in Anthropic-managed environments.

One more gap concerns the team that runs Claude Code through Amazon Bedrock. This API returns no Claude Code activity for that usage.